**How a vector database picks the context for Claude**

Retrieving context in a retrieval-augmented generation (RAG) pipeline comes down to one request to the vector database: find the stored embedding nearest to the embedding of the user's query. Embeddings are vectors of numbers that stand for text, so the database needs a definition of nearness before it can choose the chunk that Claude will receive. It looks at the angle between the two vectors and calculates the cosine of that angle. This measure is cosine similarity.